**Load-test mode in Claude apps gateway**

Load-test mode is a Claude apps gateway feature for load testing a gateway without calling a model provider. In ordinary operation the gateway is a private HTTPS endpoint that signs developers in through an identity provider and forwards their Claude Code model requests to an upstream such as Amazon Bedrock. Load-test mode lets an operator test the gateway under load with that provider left out.